A price of roughly $0.02 per task came with only 11 correct decisions out of 20 when an insurance claims agent on the Claude API was tested twice on ten claims. The scores of 7/10 and 4/10 average to 55%, far short of the required 10/10. Those numbers, reported in the Claude Cookbook cost optimization guide on August 9, 2026, describe the cheapest model in its sweep, which proved too weak for that adjudication work: Haiku 4.5.